**Q: I've worked in automotive software for years, and I'd guess data protection weighed on Impel's choice of Claude, not only model capability. Am I right?**

You are, by the account of Benjy Kest, Impel's Chief of Staff. Impel builds vertical AI solutions for automotive dealers and OEMs, and in Anthropic's customer story Kest states the requirement this way: "As a company trusted by thousands of automotive dealers, we needed powerful models without compromising company or customer data." He names both needs together, strong models and protection of Impel's own data and its customers' data. Kest added that Impel's InfoSec (information security) and Legal teams "were particularly impressed with Anthropic." The story reports that Impel runs 400-plus Claude Enterprise seats across knowledge work and engineering.